Code Review, the bug-finding agent in Anthropic's Claude Ship product for GitHub pull requests, has three review levels: quick, standard and deep. The level is set by repo, so different repositories can be reviewed at different levels. A team that wants to tune what Code Review flags does so with a file named `REVIEW.md`.